A build engineer named Tomasz runs Claude Code in a nightly job that summarizes failing tests. Nobody watches a terminal there, so he wondered how the job could tell that its pinned model was due for retirement or had been swapped for a newer one.

Claude Code warns when the installed version lists a retirement date for the requested model ID on the provider, or remaps that model to a newer one. In non-interactive mode, the mode started with the `-p` flag, Claude Code v2.1.182 and later write this warning to stderr when the output format is the default text. Capturing stderr in the job log is enough in that case.

Tomasz's job parses structured output, which works differently. With `--output-format json` or `stream-json`, he should instead read the `modelUsage` field of the result message, which tells him the model that actually ran.